Meera handles finance for an engineering team. She notices that a few Claude Haiku 5.5 requests, the ones carrying very large prompts, used up far more of a developer's monthly allowance than her per-token arithmetic predicted.

Her team sends inference through a Claude apps gateway, whose usage meter prices each response and adds the cost to the developer's spend counters. The explanation is the long-prompt rate. The list price for Claude Haiku 5.5 has a higher rate for prompts over a token threshold. A gateway server running Claude Code v2.1.293 or later prices the whole request at that rate once the prompt exceeds the threshold, not just the tokens above it. Input tokens, cache reads, and cache writes all count toward the threshold. A matching `pricing.overrides` row takes precedence: its rates apply at any prompt length unless the row sets `long_prompt`.